To learn who owns an ordinary Claude key used by Claude Managed Agents (beta) sandbox code, make a Claude API call with it from somewhere outside the sandbox. The response names the owner in this header:

```
anthropic-organization-id
```

Skip that method for a token sent to a `/v1/claude_code/routines/` URL, where a valid request starts a run. That is a Claude Code routine token, owned by the claude.ai organization that owns the routine. Ask the routine's owner for the ID, or switch to that organization and open claude.ai > Settings > Account.